**Step 9 of `custom-connector`: mapping onto the consolidated dataset**

Step 9 of the `custom-connector` skill in Anthropic's Claude for Manufacturing plugin maps a newly reached system onto the plugin's consolidated dataset schema, so downstream skills read the data without knowing it is new. Closed-job cost, for example, goes to the actual-cost columns of `production_work_orders`. Where the schema has no home for a field, Claude is told to say so and stop. Either the contract gains the field with a version bump, or the field stays out. Claude never claims "no downstream skill changes" for a field that no skill can read.